**Is there some mandatory cleanup after verifying a Claude Enterprise MCP tunnel on Docker Compose? I don't want to leave the job half done.**

The cleanup step isn't something to run after a passing test. For this deployment, cleaning up means removing the tunnel, and you should do that only once you no longer need the tunnel. While members still use the connectors that reach your MCP servers through it, leave it in place. One earlier task is worth double-checking: if you chose the **Setup token** option, an Owner should have revoked that token as soon as setup passed, because until it's revoked or expires its holder can add or revoke a CA on the tunnel.